**Q: Our team has shipped a custom `postMessage` bridge for an MCP App, and it ignores `ping` and `ui/resource-teardown`. Are we breaking something for people on claude.ai or the iPhone app?**

Not on those two hosts. `ping` is a liveness check, and `ui/resource-teardown` is the host's request that the widget clean up before unmount. claude.ai on the web doesn't send either one to widgets. Claude iOS sends `ui/resource-teardown` only when the user navigates away from the conversation. A bridge that ignores both requests therefore loses nothing on claude.ai on the web or on Claude iOS.

That statement covers only these two requests on these two hosts. The `App` class from the `@modelcontextprotocol/ext-apps` SDK handles the full host request surface and is still the recommended option for production.